After her company tripled in size, a director of engineering noticed that every team reviewed, tested and shipped code differently, and releases kept stalling. She wanted to know whether anyone had built a product around that pattern. Eno Reyes, CTO and Co-Founder of Factory, described the same problem in Anthropic's Factory case study as the background to Droids, Factory's AI-powered systems for automating software engineering work. "As software is built and companies grow, organizational structure and engineering practices become inconsistent. It leads to bottlenecks and slowdowns," he said. Reyes added that no single tool or system could handle the ambiguity required to navigate the entire software lifecycle, especially one that scaled with the organization. Factory's answer was to create autonomous systems that understand and navigate large-scale software development.